Paying half the standard price for Claude requests is possible whenever the answers can arrive later. The trade is time for cost: Messages API requests are handed over as a group, run asynchronously, and are charged at 50% of the usual rates. Classifying a backlog of forum posts fits this pattern, while a chat window where a user waits for a reply does not. The feature that offers this arrangement is the Message Batches API, called with `POST /v1/messages/batches`.